**Dashboard marks interrupted Managed Agents sessions as "completed." Why?**

*We set that label whenever the idle event says `end_turn`, which I took to mean the agent finished.*

That value covers two cases. In Claude Managed Agents (beta), `session.status_idle` reports that the agent has stopped and is waiting for input, and `stop_reason.type` is `end_turn` both when the agent finishes its turn normally and when you interrupt it. The stop reason alone therefore can't tell your dashboard which one happened.

If the label matters, have your application record its own interrupts and check that record before showing "completed." The next step is identical in either case: send a `user.message` when you have more work for the agent.